**Should my chat service end the session when Claude fails to produce a compaction summary? Feels like the conversation is broken at that point.**

Nothing is broken. On-demand compaction, a beta Claude API feature enabled by the `compact-2026-09-04` header, is a separate request that asks for a summary of your messages. If it returns a 200 with empty `content`, your history is still usable: keep it, take the next turn, and send another compaction request later. That option is open for every `stop_reason` the response might show.

The failed attempt isn't free, though. It's billed, and you'll find it reported in `usage.iterations`. The entry shows zero usage when the API couldn't make a summarization call at all.